**`caller` naming code execution**

`caller` is a field on `tool_use` blocks in programmatic tool calling on the Claude Messages API. If it names code execution, the call came from Claude's code. A call of that kind can't be async, so its answer must be a final result and not a running one. The restriction is per call: the message that carries the final result can also hold a late result belonging to another, async call.